Testing a recovery procedure, an engineer at a plant-nursery webshop feeds a saved checkpoint file to the Access Transparency check, and it fails at once.

A checkpoint is the signed statement that commits to every entry so far in the organization's transparency log (beta). When Anthropic's verifier `axt-verify` receives one as a file, two conditions produce exit status `1`, a verification failure.

The first applies to `--from`: the file's signature must verify under the ECDSA key built into the installed `axt-verify` release, which matters for an archive signed before a key rotation. The second applies to both `--from` and `--from-trusted`: the file's origin must be the organization's own. The origin is the checkpoint's first line, `axt.anthropic.com/<your organization UUID>`, derived from the `--org` value, so a file from another organization's log fails with either flag.